**`BetaRunnableTool.of` in the Claude Java SDK only takes a class and a lambda. Where do the name and descriptions come from, then?**

From the input class itself, which is why the beta tool runner needs no explicit name or schema from you. Take this class:

```java
@JsonClassDescription("Add two numbers together")
static class CalculateSum {
    @JsonPropertyDescription("First number")
    public double a;

    @JsonPropertyDescription("Second number")
    public double b;
}
```

The SDK snake-cases the class name, so `CalculateSum` becomes the tool `calculate_sum`. The `@JsonClassDescription` text turns into the tool's `description`. Each public field becomes a property, and its `@JsonPropertyDescription` text becomes that property's `description`, so `a` is described as "First number". Both annotations are Jackson's, imported from `com.fasterxml.jackson.annotation`.